When an outcome evaluation on a session has ended, the matching event data in the Claude API's beta webhooks is marked with the `type` value `"session.outcome_evaluation_ended"`. That data identifies the session through `session_id`, the organization through `organization_id` and the workspace through `workspace_id`, and it still includes the deprecated `id`. This shape is defined as `BetaWebhookSessionOutcomeEvaluationEndedEventData`.